The wait tool (`wait_20261101`), which is part of async tools on the Claude API, needs no beta header. Neither do two other client tools that your application executes, the memory tool (`memory_20250818`) and the bash tool (`bash_20250124`). On the server side, where Anthropic's infrastructure does the running, web search, web fetch, code execution and tool search are likewise usable without one.